**I assumed the labels we block only affect members of our Claude organization. A colleague in another division, who isn't a member, says the Microsoft 365 connector refused a file for him. Is that related?**

It can be. With sensitivity label blocking (beta, Enterprise plans), Anthropic's Microsoft 365 connector blocks your chosen Microsoft Purview labels for everyone who uses it with a work or school account from the connected Microsoft Entra tenant. That includes people outside your Claude organization. The effect also runs the other way: if a second Claude organization connects to the same tenant, the connector blocks every label that either organization chose. Your own members could therefore be refused content because of a label on the other organization's list.